**Library marketplace or a specific one**

A new plugin goes into the library marketplace when its create request names no destination. To send it to a particular marketplace instead, look up that marketplace's ID first:

```
GET /v1/organizations/plugin_marketplaces?owner_type=organization&source=manual
```

The request that creates the plugin, `POST /v1/organizations/plugins` in the Claude Enterprise Plugins API, accepts that ID in the `marketplace_id` field. Supplying the field selects the marketplace, and omitting it selects the library.